**Running, pausing and archiving a deployment: required IAM permissions**

Each lifecycle action on a deployment in Claude Models on Google Cloud (Anthropic managed) has a permission of its own rather than sharing `deployments.update`. Running, pausing, unpausing or archiving is a `POST /v1/deployments/{deployment_id}/<action>` call, checked against `deployments.run`, `deployments.pause`, `deployments.unpause` or `deployments.archive` respectively. Together with `deployments.create`, `deployments.update`, `deployments.get` and `deployments.list`, the count reaches eight. A Viewer (`roles/claude.viewer`) is restricted to the two read permissions, so triggering these actions through a predefined role takes `roles/claude.user` or `roles/claude.admin`.